The Claude Tag guide for startups, which Anthropic published on November 13, 2026, says triage is usually the first task that teams hand to Claude. It describes triage channels as notoriously noisy, with constant interruptions from Sentry errors, Datadog alerts, customer bug reports and support requests. When Claude sits in such a Slack channel as first responder, the guide says, the first pass is often finished before the on-call engineer opens their laptop.